**I've been reading through the Port IO plugin's tools and I'm trying to work out the pattern. Does every kind of Port object that Claude can list also get a matching upsert tool?**

Four of them do, but not all. In the Port IO plugin for Claude, the paired types are blueprints (list_blueprints and upsert_blueprint), entities (list_entities and upsert_entity), scorecards (list_scorecards and upsert_scorecard) and actions (list_actions and upsert_action). The names follow a small convention: the list tools are plural and the upsert tools are singular. Integrations are the exception, since the plugin has list_integrations with no upsert counterpart among its 12 tools. Actions also have a third tool, run_action, beyond their list and upsert pair.